**Which build is actually running?**

Two engineers share a sticky note that says "tunnel updated in spring." Their employer, a film-equipment rental house, lets Claude Enterprise members check camera availability on an MCP server through an MCP tunnel. Nobody can say exactly which release of the tunnel stack runs on each of their two hosts.

Anthropic lists the releases of Claude Enterprise MCP tunnels with versions and digests. The engineers can compare each host against that Releases list and record the version and digest in place of a season. Upgrading a release, or leaving research preview, is covered separately under Migration.

Before any change, they should count tunnel clients, meaning each pod or host that runs the stack. A tunnel allows 4 at a time, but you should run 3 at most, because a change can add one.